**Migrating gradually: is leaving old markers on the final message harmful?**

*Legacy code tags the last message block with `cache_control`. New middleware adds the request-level field for all Claude calls. Safe to run both for a while?*

That depends on whether the two TTLs (cache lifetimes) agree. If the last block's explicit `cache_control` has the same TTL as the top-level one, automatic caching is a no-op: it adds nothing, and the explicit marker does the job. If the TTLs differ, the API returns a 400 error.

So `{"type": "ephemeral"}` in both places is harmless. A last block marked `{"type": "ephemeral", "ttl": "1h"}` under a top-level `{"type": "ephemeral"}`, which defaults to 5 minutes, fails. Audit the legacy TTL values before enabling the middleware.